Each night, a restaurant group's script sorts customer reviews into topics such as service, food and noise, using Claude Haiku 4.5. The operations manager wants a monthly figure, and the developer has counted 20 million tokens going in and 1 million coming out.

Claude Haiku 4.5 charges $1 per million tokens (MTok) for base input and $5 / MTok for output, in USD. Without caching, the month comes to $20 plus $5, or $25.

Part of that input is a long set of sorting instructions repeated at the start of every prompt. If that prefix goes into the prompt cache, Claude Haiku 4.5 bills the write at $1.25 / MTok for the 5-minute cache or $2 / MTok for the 1-hour cache. Later reads of the prefix, called cache hits and refreshes, cost $0.10 / MTok, a tenth of its base input rate.